The Financial Services marketplace makes Anthropic's financial services plugins available in Claude. To add it, open Claude and go to Customize > Plugins > Add > Add marketplace. Select Browse Anthropic sources, select Add next to Financial Services, then select Done. Its plugins are then available to add. Team and Enterprise plans work differently: Browse Anthropic sources does not appear, and an admin adds Financial Services for the whole organization from Organization settings > Plugins & skills.